**Showing a readable placeholder for a Claude Code skill**

Suppose a skill should signal that it works on a branch, but `<branch>` in its description comes out as `&lt;branch&gt;`. Claude Code displays angle brackets that way in the `description` and `when_to_use` fields of `SKILL.md` frontmatter. There are two fixes. One keeps the placeholder where it is and rewrites it as `[branch]`. The other takes it out of the text and adds this frontmatter line:

```yaml
argument-hint: <branch>
```

Skills that are uploaded to claude.ai or the Skills API as well need a check first that `argument-hint` is accepted in those places.